**`ant auth login` and billing notices in Claude Code**

`ant auth login` provides a sign-in that Claude Code can use, and usage on it is billed to your Claude Console organization. Claude Code 2.1.319 added a warning for when your claude.ai login ends and Claude Code continues on that sign-in. The release also added a line at startup that names the billed Claude Console organization in a case where Claude Code uses the `ant auth login` sign-in.